`agent_id` is the identifier that a Claude Managed Agents application keeps after calling `agents.create()` once during setup. Each later run loads the stored value and calls only `sessions.create()`. A config file, an environment variable or a secrets manager can hold it. When setup and runtime share a Python file, a guard keeps the creation off the hot path:

```python
if agent_id is None:
    # setup only: call agents.create() and persist the returned ID
    ...
# every run: call sessions.create() with the stored agent_id
```